A total of `643` API reference pages were captured for the Zoom Meeting SDK on iOS, against `55` pages of docs. These two counts make up the "Crawl Coverage Snapshot" in the iOS Reference Map, one of the reference files in the Zoom plugin for Claude. Partner-built, that plugin is hosted in the GitHub repository anthropics/knowledge-work-plugins.